Now and then, a bookkeeping agent on Claude Opus 5.6 passes its token trigger and comes back with no recap of the earlier work. The agent has tools for fetching invoices, and it uses threshold compaction, the Messages API beta (header `compact-2026-01-12`) that summarizes older context once input tokens reach a trigger.

This is a known limitation of requests that include `tools`. During the internal summarization step, Claude Opus 5.6, like any model used for compaction, occasionally calls a tool rather than writing the summary. The response then holds a `compaction` block with `content: null`.

Python code that replaces its stored history should test for this first:

```python
compaction_block = next(
    (block for block in response.content if block.type == "compaction"), None
)
has_summary = compaction_block is not None and compaction_block.content is not None
```

Here `response` is the result of `client.beta.messages.create`. Without a summary, the agent continues with its full history. Compaction `instructions` that forbid tool calls prevent the failure, though message threads don't accept `instructions`.